**Pretty-printed on one call, compact on the next**

Formatting is never why Claude Platform says a fallback credit retry differs from the refused request. One body can be indented and the other compact, or their keys can appear in another order, without affecting the match. The real difference lies elsewhere, such as in a field, a message or a beta. To locate it in this beta feature (`fallback-credit-2026-07-01`), where a refusal's token is redeemed on another model, record the body of each request and put next to it that request's `anthropic-beta` header.